**Q: Why did `/permissions` reject my `rm -rf` rule?**

The rule has no tool name, so Claude Code would skip it at the next start. Claude Code 2.1.332 improved the `/permissions` command to refuse any rule that would be skipped at the next start and to show the reason for the refusal. A bare `rm -rf` with no tool name is the example that the 2.1.332 changelog gives. Read the reason that `/permissions` displays, and for this rule add the missing tool name.